**Six renamed beta union fields in the latest Claude Go SDK**

The latest version of the Claude Go SDK removes a stray `s` from these beta union field names:

| Older v2 name | Latest name |
| --- | --- |
| `OfBetaManagedAgentsAgents` | `OfBetaManagedAgentsAgent` |
| `OfBetaManagedAgentsAdvisors` | `OfBetaManagedAgentsAdvisor` |
| `OfBetaManagedAgentsMultiagentSelfs` | `OfBetaManagedAgentsMultiagentSelf` |
| `OfBetaManagedAgentsAgentWithOverridess` | `OfBetaManagedAgentsAgentWithOverrides` |
| `OfBetaManagedAgentsModelConfigsEffortBetaManagedAgentsEffortLevel` | `OfBetaManagedAgentsModelConfigEffortBetaManagedAgentsEffortLevel` |
| `OfContainers` | `OfContainer` |

The `OfContainer` rename applies to the beta unions, and `MessageCreateParamsContainerUnion` keeps `OfContainers`. Constructors named after the first two fields are renamed the same way. The other four fields have no constructor in v2.